# How to set up Claude for Legal in Claude Code

Claude for Legal is a set of practice-area plugins published in the GitHub repository anthropics/claude-for-legal. Setting it up in Claude Code takes four steps.

**1. Add the marketplace.** Replace the placeholder with the repository's absolute path or a GitHub URL.

```bash
/plugin marketplace add <path-to-this-repo>
```

**2. Install the plugins that match your practice, then restart Claude Code.**

```bash
/plugin install commercial-legal@claude-for-legal
/plugin install privacy-legal@claude-for-legal
/plugin install corporate-legal@claude-for-legal
```

**3. Run setup once for every plugin you installed.**

```bash
/commercial-legal:cold-start-interview
/privacy-legal:cold-start-interview
/corporate-legal:cold-start-interview
```

The cold-start interview produces the plugin's practice profile, a plain-English file covering your playbook, escalation rules and house style. It is saved at `~/.claude/plugins/config/claude-for-legal/<plugin>/CLAUDE.md`, and every other skill in the plugin reads from it. The repository's README says to run the interview before anything else and names skipped setup as the single most common reason a skill produces generic output.

Allow 10–20 minutes for each plugin. You will be asked to point at seed documents that fit the plugin, for example a signed MSA (master services agreement), a playbook or a prior review memo, and more of them is better. If time is short, the quick start option is meant to make you productive in 2 minutes, with refinement left for later.

**4. Connect a research tool early.** The README advises starting with one, since citations are unverified without it. The plugins' citation guardrails look for four research tools: CourtListener, Trellis, Descrybe and Solve Intelligence.

To pick up later updates, run `/plugin update`. Whatever the plugins produce is a draft for attorney review, not legal advice.